A locksmith's quote generator in Ruby crashed while joining the pieces of Claude's reply, so its developer added a filter comparing each piece's kind to a quoted string. The crash stopped, but now every quote comes out blank.

Both symptoms come from how the Anthropic Ruby SDK represents `message.content`, an array of different block objects. The crash happened because `.text` raises NoMethodError on any entry that isn't a TextBlock, such as a ThinkingBlock or a ToolUseBlock. The blank output happened because `.type` is a Symbol: `block.type == "text"` never matches, so the filter discarded everything.

The working version compares with `:text` before touching `.text`:

```ruby
message.content.each do |block|
  puts block.text if block.type == :text
end
```

In this code, `message` is the value returned by `client.messages.create` for a Claude API request.